**Can a deployment start with no tunnel at all?**

Yes, provided the host uses programmatic access, meaning authentication through Workload Identity Federation. In that flow for Claude Platform MCP tunnels, a research preview, the setup component creates the tunnel whenever no tunnel ID is supplied. A manual deployment cannot begin empty-handed and needs a tunnel made in the Claude Console first. To reuse a Console-created tunnel under programmatic access, record its ID, which begins with `tnl_`, and export it before running setup. The variable that holds it, or stays unset for auto-creation, is `TUNNEL_ID`.

```bash
export TUNNEL_ID=tnl_...
```